**Letter to a new teammate: why our prompt builder runs only once**

Welcome aboard. You will notice that our research assistant, which runs on Claude Fable 5.1 through the Claude API, stores its system prompt with each conversation. Here is the reason.

With preserved thinking, every `thinking` block we replay is checked against the conversation that came before it. We used to render a template per request, filling in the time, working directory, account line, feature flags and version string. Each new value was a `system_rerendered` break, which `prefix_diff.py` (the script that compares requests) prints as `system[i] changed at char N`. Memory and instruction files pulled into the template did the same. Now we render once and replay the stored bytes. Facts about the session go into the first turn, and later changes are appended as `role: "system"` messages.

Please don't refresh that first turn either. Reassigning `messages[0]`, regenerating its context header, or even moving text out of it mid-conversation gives `first_message_rewritten`. Append a message that describes what changed.

Files need a moment of thought about trust. One that only we control may go in a system message. One that the user expects Claude to follow, such as their own style notes, may go in a user message. A file or stored memory they wouldn't expect Claude to trust travels only in a `tool_result` block, and that includes its first version.

You may be tempted to rebuild the prompt when we fall back to another model. A switch grants no such permission. If the new text persists into later requests on the model that produced the thinking, that is a break, and a fixed prompt per model can be one as well. Rebuild only for a new conversation, a reset the user invoked, or a post-compaction request carrying no thinking blocks.